**Q: I'm starting on a Zoom integration with Claude and I keep seeing scope names like `iq_deal:read`. Is there somewhere in Anthropic's Zoom plugin that lists what these old-style scopes actually unlock?**

Yes. The Zoom plugin, at `partner-built/zoom-plugin` in the anthropics/knowledge-work-plugins GitHub repository, has a reference file in its OAuth skill: `skills/oauth/references/classic-scopes.md`. It lists Zoom's classic OAuth scopes by product group, each with a short description and the APIs associated with it. The file credits https://developers.zoom.us/docs/integrations/oauth-scopes/ as its origin. Your `iq_deal:read` scope sits in the Zoom IQ group, which includes the `iq_conversation`, `iq_deal`, `iq_playlist` and `iq_team` scopes, among others.